A project, in Anthropic's archived riv2025-long-horizon-coding-agent-demo, is a named set of prompts stored under `prompts/{project-name}/`. The `PROJECT_NAME` environment variable selects which one the agent uses. Just one file is required in the directory: `BUILD_PLAN.md`, the specification that the agent reads and implements. According to the onboarding guide, `canopy` is the only project that exists, so its build plan is at `prompts/canopy/BUILD_PLAN.md`.